A finance manager at a retail chain has been asked for two numbers before approving any spending on AI-run advertising: how much staff time it could save, and whether the ads would earn more per dollar. Anthropic's case study on Advolve, a company that automates digital marketing with Claude as its platform's orchestrator, reports one company's results on both. With Claude, Advolve cut operational work time by 90%. It also raised its customers' return on ad spend, abbreviated ROAS, by 15%. The first figure concerns time spent on operations, and the second concerns what Advolve's customers got back from their advertising money. Both numbers come from Anthropic's case study and describe Advolve's results specifically.